At most 4 questions go out to workers per round early in a siege run, and at most 10 per round once escalation has started. The switch comes at the escalation round, ESC_ROUND. In `/math-proof:siege`, part of Claude Code's math-proof plugin, these questions are called queries; the early limit of 4 is the default of WAVE and the later limit of 10 is the default of WAVE_DEEP.